**Setting `input_tagging` in the Claude apps gateway**

`input_tagging` tells the Claude apps gateway to add the input tags that an Amazon Bedrock guardrail's prompt attacks filter needs. Put it inside the `guardrail` block, use one value on every `bedrock` upstream (otherwise the gateway refuses to start), and restart. The gateway server needs Claude Code v2.1.316 or later. According to Amazon Bedrock's documentation, every filter in the guardrail stops evaluating untagged content once a request carries tags, so try the key on a test gateway first.

```yaml
upstreams:
  - provider: bedrock
    region: us-east-1
    auth: {}
    guardrail:
      id: gr-abc123
      version: "1"
      input_tagging: user_messages
```